# Worked example: issuing a server certificate for an MCP tunnel with two routes

An engineer deploys a Claude Enterprise MCP tunnel with Kustomize. Kustomize and `kubectl apply` need the "Your own server certificate" option, so the engineer issues the certificate that the stack's proxy (`mcp-proxy`) presents. The tunnel's page shows the domain `abc123.tunnel.anthropic.com`, and the stack has two routes to MCP servers, `docs` and `search`.

**The CA.** No certificate authority (CA) for this option is active on the tunnel yet. The engineer creates a self-signed root CA in the organization's certificate system, meeting all the CA certificate requirements, and saves its certificate as `ca.crt`. The CA is dedicated to the tunnel for a specific reason: a holder of a connect token who can get this CA to issue a certificate for the tunnel domain can impersonate the proxy.

**The names.** The files `tls.crt` and `tls.key` come directly from that root and meet all the server certificate requirements. Two sets of names are valid:

- The wildcard `*.abc123.tunnel.anthropic.com`
- Each route's hostname, such as `docs.abc123.tunnel.anthropic.com`, with one for `search` as well

**Trust and check.** With an Owner, the engineer adds the CA to the tunnel, then checks the server certificate. Work continues only because the check passes.

**Delivery.** The `certificates` block in `values.yaml` is replaced, and the Secret is created in the directory that holds both files:

```yaml
certificates:
  serverCertSecret: tunnel-tls
```

```bash
kubectl -n mcp-tunnel create secret generic tunnel-tls \
  --from-file=tls.crt --from-file=tls.key
```

Because this deployment runs neither a setup component nor a renewal job, the engineer schedules a renewal ahead of the certificate's expiry.